# Ask the platform desk: "Can I continue my terminal session in a browser?"

*I run self-hosted Claude Managed Agents with Docker Compose on my laptop for development. With the `ant` CLI and the IDs of my agent and environment, I started chatting like this:*

```bash
SESSION_ID=$(ant beta:sessions create --agent "$AGENT_ID" \
  --environment-id "$ENVIRONMENT_ID" --transform id --raw-output)
ant beta:sessions connect "$SESSION_ID"
```

*I would like to see that session in a browser. Will I lose it by quitting the chat?*

Quitting does not stop it. Pressing Ctrl+C leaves the chat view that `connect` opened, while the session itself goes on running.

The browser view is the console on your server. It needs single sign-on, and the release provides a mock sign-in provider for trying it on the Compose stack. Check your data first, because the mock provider is only for data that you can throw away. It issues an administrator's token to anyone who reaches it. If your laptop runs Docker Desktop, the agent's sandbox containers are among those who can. Some Docker Engine releases before 28.3.3 also let machines on your network reach it.

After you restart the stack with the mock provider, open `http://127.0.0.1:8400/` in a browser on that same laptop. Click **Continue with SSO** and sign in as **alice**, the demo administrator. Your session is listed under **Sessions** in the sidebar.

Select it, and the page updates as the agent works. You can send the agent a message from that page too. For later work, the console also lets you create agents and start sessions.